**Route scope: a whole host and port**

A route in a Claude Enterprise MCP tunnel maps a name to an internal address, as in this entry for an OAuth authorization server:

```yaml
routes:
  auth: https://sso.example.corp:8443
```

Every path on that host and port becomes reachable, both by Claude and by any process that can reach the tunnel's proxy. For that reason, point an authorization server's route at an address that serves only the OAuth endpoints if you can.